**`kubectl delete pod` and `--force` for sandbox pods**

`kubectl delete pod` is how a self-hosted Claude Managed Agents sandbox is stopped by hand on Kubernetes, with `POD` and `SANDBOX` holding the pod's and sandbox's names:

```bash
kubectl -n cma delete pod "${POD:-${SANDBOX:?}}" --grace-period=1
```

The command prints `deleted` before the pod has stopped, so the old pod can run until the command returns. A replacement pod can also start. Don't add `--force`: that flag hides the pod and doesn't stop it.